The improver skill, the observer agent in Warp's self-improvement loop that proposes edits to a domain-specific base skill, deserves extra writing effort according to the Warp team. The payoff goes beyond one agent loop because improver skills are very reusable across use cases. Founder Zach Lloyd says, "Outside of the domain specific knowledge component, this is a fairly reusable mechanism—the improver skill for a code review agent is not that different from the improver skill for any other agent."